Tomás is building an editing tool for a publisher's Model Context Protocol (MCP) server. His function takes three strings, and he has explained each one in code comments for his teammates. Looking at a bare name like `old_str`, he wonders how Claude is supposed to know what belongs there.

The MCP Python SDK handles this with the `Field` class from Pydantic. He imports it, then gives each parameter a type hint and a `Field` with a `description`:

```python
from pydantic import Field
```

Inside the tool function's signature, the parameters then read:

```python
doc_id: str = Field(description="Id of the document to read")
old_str: str = Field(description="The text to replace. Must match exactly, including whitespace.")
```

These descriptions help Claude understand what each parameter expects. Tomás doesn't write a JSON schema for them, because the SDK generates it from his type hints and field descriptions.